During live charity auctions, an app writes short announcements with Claude, and the developer wants a second model to take over when the first one can't supply an answer. She hopes to name the alternates in the request and let the platform switch between them. The app calls Amazon Bedrock's `bedrock-runtime` endpoint, which serves the `InvokeModel` and `Converse` APIs.

What she has in mind is server-side fallback, configured with the `fallbacks` parameter. It is not supported on `bedrock-runtime`, so the parameter should be left out of these requests.

The replacement on this endpoint is the client-side fallback pattern. The switch between models happens on the client, in the auction app's own code, which sends the request to another model when a fallback is needed.